**`getHostContext()` and `hostcontextchanged` on the MCP Apps `App` class**

`getHostContext()` is the method of the `App` class in `@modelcontextprotocol/ext-apps` that exposes the initial host context, the object Claude passes to the widget, once `connect()` resolves. Later updates, such as the user toggling dark mode, arrive through the `hostcontextchanged` event and carry only the fields that changed. Register the listener before connecting so that an early update isn't missed. In this TypeScript, `app` is the `App` instance and `applyHostContext` is the app's own function for applying whichever fields are present.

```ts
app.addEventListener("hostcontextchanged", (changed) => applyHostContext(changed));
await app.connect();
const initial = app.getHostContext();
```